**Worked example: cleaning up a set of event photos with Adobe for Claude**

A club organizer has a batch of photos from a weekend event and a long planning document, and wants to deal with both in one Claude conversation. Adobe for Claude, Adobe's plugin in the Claude marketplace, is operated by describing what to make or change. Its listing says that Adobe can help turn ideas, images, videos, and documents into polished outputs, and it names editing multiple photos among its examples, alongside creating assets, editing and organizing PDFs, and resizing video.

*Locating the material.* The organizer asks for the event photos among their Creative Cloud assets. Finding those assets is part of the plugin's ability to search, organize, and summarize content directly from the conversation.

*Editing the batch.* Photos can be edited individually or in bulk. The organizer describes a change for the whole set: adjust the color and lighting, and straighten the images.

*Editing single photos.* Three pictures get separate treatment. In the first, the background is blurred; in the second, it is removed. The third is framed too tightly, so the organizer asks to expand it. Cropping is also available when a photo needs the opposite change.

*Handling the document and files.* Last, the organizer asks for a summary of the planning document and tidies up the related files. Summarizing documents and managing files belong to the same capability as the asset search, and both happen from the conversation.